**Q: We're planning our own rollout, and my guess is that Zapier's leadership picked Claude first and then told staff to start using it. Is that how it went?**

It went the other way around. Anthropic's Claude Enterprise case study says Zapier's path to Claude began with grassroots adoption. Before there was any company-wide rollout, dozens of Zapier employees were already using Claude for their personal productivity, and this was particularly true of the Marketing team.

Reid Robinson, Zapier's Lead Product Manager of AI, described the demand that came from staff. "Many teams were very vocal about wanting access," he said. "They were very happy to finally get access to Claude."